# A conversation about agents, files and batches under EFS

Two engineers are planning a research tool for a Claude Platform workspace that uses Enterprise Frontier Safeguards (EFS). EFS is a beta offering that gives eligible organizations Zero Data Retention (ZDR) for Messages API requests.

**Priya:** I'd like to build the tool on Claude Managed Agents. Does the workspace's ZDR carry over?

**Tomás:** It doesn't. Support is partial: only some EFS workspaces can run sessions, so we'd check ours first. Where sessions do run, Anthropic stores each session's data, prompts and responses among it. EFS doesn't cover that data, and sessions aren't ZDR-eligible.

**Priya:** Suppose we call the Messages API directly, with code execution and documents uploaded through the Files API.

**Tomás:** EFS covers the Messages API requests, whichever model we choose. The code execution containers and the Files API uploads are excluded. Whatever a Claude Platform feature stores for its own use lies outside EFS, even if we invoke the feature within a Messages API request. Batch API results and Managed Agents sessions are in the same group.

**Priya:** The nightly summaries were going to be batches.

**Tomás:** Some organizations can't use the Batch API in an EFS workspace at all. If we can, batches aren't eligible for ZDR, since Anthropic keeps their prompts and responses outside our bucket for up to 29 days. We also couldn't review them. A batch has no Transcript, meaning the readable copy of a prompt and response.

**Priya:** Is there a fallback?

**Tomás:** In both cases we can submit each request separately through the Messages API.